# Questions before adopting multiagent sessions in Claude Managed Agents

**What is a session thread?**
It is the place where one agent of a multiagent session does its work. Each agent has its own, and a workflow run also creates them. When you need to inspect the activity of one specific agent, its session thread is where you look.

**Is the feature generally available?**
No. Claude Managed Agents, session threads included, has beta status. The beta header is `managed-agents-2026-04-01`.

**Which platforms offer it?**
Four platforms, each in beta:

- Claude API
- Amazon Bedrock
- Claude Platform on AWS
- Claude Models on Google Cloud (Anthropic managed)

**Does zero data retention (ZDR) cover it?**
Managed Agents is not ZDR-eligible, apart from self-hosted Managed Agents under Legacy ZDR.

**How long do transcripts last?**
Until you delete them. A session is a stateful resource, so its transcript persists after the work ends.

**Does each thread get its own spending cap?**
No. The session budget is a single cap, and every thread in the session shares it. Its amount is expressed in cents, so a $5 cap is written as "500".

**What if threads are served by different models?**
Each thread's cost is priced at its own served model. If one thread is served by `claude-opus-5` and another by `claude-haiku-5-5`, both of which Managed Agents supports, each is priced at its own model, and both costs count against the same cap.

**What happens when the cap is reached?**
Threads pause, and each does so independently of the others.